**Q: Surely the easy way to send `anthropic-workspace-id` everywhere in the Claude API PHP SDK is the client's `extraHeaders`? A middleware looks like overkill.**

Avoid the client's `extraHeaders` for this header. The tool runner and the Managed Agents methods send `extraHeaders` of their own, and those replace the client's set, so a workspace header placed there is lost on those requests.

For a key that isn't scoped to one workspace, use a middleware when you want a client-wide setting. That is a function that adds `anthropic-workspace-id` to the request and returns `$next($request)`, registered in the `'middleware'` array of `requestOptions:`. Its header does reach the tool runner and the Managed Agents methods. The alternative is to pass `workspaceID:` on each `create()` call.